**Briefing for an operator: how much of an MCP tunnel install is yours to do**

The work involved in deploying MCP tunnels on Claude Platform (research preview) with Docker Compose depends on whether the tunnel uses programmatic access.

With programmatic access, a `setup` service does the provisioning and leaves the tunnel domain, the tunnel token and the certificates in `data/`. After it finishes, four actions are left. Export `TUNNEL_DOMAIN`, write `config/mcp-proxy.yaml`, export `TUNNEL_TOKEN`, and run `docker compose up -d`. The domain export has to precede the config, because `${TUNNEL_DOMAIN}` is substituted while the file is written.

Without programmatic access, no `setup` service exists, and the token, the certificates and the certificate authority (CA) registration become manual tasks. Take this path if **Set up programmatic access** was never turned on, or if you are developing and testing locally. It begins in the Claude Console, where you copy the token and domain. You then scaffold with `mkdir -p mcp-tunnel/{data,config}` and generate certificates with `openssl`. The third step returns to the Console to register the CA. Steps four and five write `config/mcp-proxy.yaml` and `docker-compose.yaml`, and the compose file holds only `cloudflared` and `mcp-proxy` unless you append the optional sample server. The sixth step is `docker compose up -d`.

One line of the manual compose file deserves a check before startup:

```yaml
command: tunnel --no-autoupdate run --url http://localhost:8080
```

The `--url` flag tells cloudflared where to forward traffic. No ingress rules are pushed in the manual flow, so cloudflared has no route when the flag is absent and answers each request with a 503.